Grant writers use a drafting tool with a dropdown of Claude Opus and Claude Sonnet versions, served through Microsoft Foundry (hosted on Anthropic). Proposals take weeks of back-and-forth, so the developer wants old exchanges summarized for him and must decide which dropdown entries can offer it.

Threshold compaction does this: the Messages API summarizes older context inside an ordinary request once a token threshold is reached. It is in beta and requires the `compact-2026-01-12` header.

Six Opus models support it on this platform: Claude Opus 5.6, 5.5, 5, 4.8, 4.7 and 4.6. Four Sonnet models do as well: Claude Sonnet 5.6, 5.5, 5 and 4.6. Claude Models on Google Cloud (Google managed) lists exactly these Opus and Sonnet versions too. Each listed entry can enable the feature with a `compact_20260112` edit in `context_management.edits`.